**Instructions that load in every Claude Code session**

Repeating the same background at the beginning of each Claude Code session is avoidable. When there are instructions Claude should always have, or context about a project that it needs every time, they can be written down once and persist from one session to the next. The place to put them is CLAUDE.md, which Claude Code loads whenever a session starts.